An administrator of a Claude Enterprise organization who wants to choose the default installation setting for one of the organization's own plugin marketplaces does so through the Plugins API of the Claude API. The operation is named Update Plugin Marketplace, and it uses the POST method on this path:

```
POST /v1/organizations/plugin_marketplaces/{marketplace_id}
```

It works on marketplaces that the organization owns, while a member's personal marketplace is refused with a 403. Organizations on Claude Platform (Claude Console), or with HIPAA readiness enabled, have no access to the Plugins API.